Ibrahim looks after a lab where Claude Code plugins sit partly on local disks and partly on a network share. Several users report `path couldn't be checked`, each with a different code in parentheses, and he wants to know which repair goes with which.

The code comes from the operating system and points to the cause:

- `ELOOP`: a symlink in the path points at itself or forms a loop. Replace the self-pointing link with a real folder, or delete it.
- `EIO` or `ESTALE`: the path is on a network mount that is broken or stale. Remount the share.
- `EACCES`: a directory above the path denies permission to traverse it. Restore the user's execute permission on the directories above the path.

Once the path is repaired, `/reload-plugins` or a restart of Claude Code loads the plugin or component.